Which model answered, the first choice or the fallback? After a request that may have been refused and retried on the Claude API, the response itself says so. In Anthropic's Python recovery example for the fallback credit beta (`fallback-credit-2026-07-01`), the conversation starts on `claude-opus-5-5`, and all retries after a refusal target `claude-opus-4-8`. A successful retry overwrites the `response` variable, so the closing statement, `print(response.model)`, reports whichever of the two models produced the final result.